A candidate at a design consultancy turns down the job after the recruiting tool has already emailed them a link to join the company's Claude organization. The developer wants that link to stop working.

In the Claude Enterprise Admin API, `DELETE /v1/organizations/invites/{invite_id}` withdraws a `pending` invite and deactivates the link in the invitation email. It requires an Enterprise Admin API key with the `write:members` scope. In the Python SDK:

```python
client = anthropic.Anthropic()

deleted_invite = client.organization.invites.delete("invite_01QrStUvWxYzAbCdEfGhIj")

print(f"id: {deleted_invite.id}")
```

The call works only while the invite is pending. If the candidate has already accepted, withdrawing returns 400, and the tool should remove the member instead. Withdrawing an `expired` invite returns 400 as well. The recruiting tool can read the invite's `status` first and choose the action from it.